**Worked Example: An Owner's Monthly Review with Trussi AI**

Consider the owner of a roofing company who has connected the Trussi roofing CRM to Claude through the Trussi AI plugin and wants to review the business in one chat.

She opens with sales: "Show me the pipeline, the dashboard and the leaderboard." Trussi AI supports all three checks.

Her next question concerns money coming in. She asks for month-by-month revenue, then for AR/collections (AR stands for accounts receivable), and then for marketing-channel performance, all of which the plugin can pull.

One job catches her attention, so she asks Claude to open it. The plugin can find a project or customer with full job detail, meaning status, quotes, files and measurements. From there she requests the profit analysis, the insurance supplements, and the worksheets, which show signed value, collected and balance due.

The plugin's ten listed "get" tools carry names that match many of these topics:

```
trussi_get_pipeline
trussi_get_dashboard
trussi_get_leaderboard
trussi_get_revenue_trend
trussi_get_collections
trussi_get_marketing_channels
trussi_get_project
trussi_get_profit_analysis
trussi_get_project_worksheets
trussi_get_activity
```

What the owner sees depends on who she is in the CRM. The Trussi AI listing states that data is scoped automatically by role and branch, so that owners, reps and production staff each get the right data. A rep asking the same questions would receive data scoped to the rep's own role and branch.